**Exact JSON for reporting progress on a test run?**

*Claude Messages API, async tools. Tests half done, one failure already. What block do I send?*

Send an ordinary `tool_result` block in your next `user` message, ahead of any text:

```json
{
  "type": "tool_result",
  "tool_use_id": "toolu_01",
  "content": "Job 12: 120 of 228 tests done so far. FAILED test_login",
  "status": "running"
}
```

The `tool_use_id` is the ID of Claude's original call, the one you first answered with a running result. Setting `status` to `"running"` keeps the call open, so more results can follow. The `content` names the job, shows that work continues ("so far") and carries the new output. Async tools, which let an application answer a slow call immediately and deliver results later, need no beta header of their own.